# Design note: what `/terminal-setup` changes besides Shift+Enter

The `/terminal-setup` command in the Claude Code CLI writes a Shift+Enter keybinding in some terminals, and in several it adjusts other settings. What it touches depends on where it runs.

| Terminal | Setting | Change |
| :- | :- | :- |
| VS Code, Cursor, Devin Desktop | `terminal.integrated.gpuAcceleration` | Set to `"off"` |
| VS Code, Cursor, Devin Desktop | `terminal.integrated.mouseWheelScrollSensitivity` | Set for smoother scrolling in fullscreen mode |
| iTerm2 | "Applications in terminal may access clipboard" | Enabled |
| Apple Terminal | "Use Option as Meta Key" | Enabled on macOS 26 and earlier only |
| Apple Terminal | Profile's audible bell | Turned off, except in screen reader mode |

**Editors.** GPU acceleration is switched off to prevent garbled text in the integrated terminal. Setting the value back to `"auto"` and reloading the editor window undoes it.

**iTerm2.** The clipboard permission, found under Settings → General → Selection, allows Claude Code's `/copy` command to write to the system clipboard. The command identifies iTerm2 even when it is run from within tmux. A restart of iTerm2 is needed before the change applies.

**Apple Terminal.** The Meta setting makes Claude Code's Option-key shortcuts work, and it can be checked by hand under Settings → Profiles → Keyboard. The first-run terminal setup prompt follows the same macOS 26 and earlier limit and also turns off the audible bell. In Claude Code's screen reader mode, `/terminal-setup` does not alter the bell, which keeps it audible. A bell silenced by a previous run is restored under Settings → Profiles → Advanced → "Audible bell".